The client registration priority order in Model Context Protocol (MCP) authorization (version 2026-07-28) applies to clients that support all registration options. Such clients SHOULD proceed as follows:

1. Use pre-registered client information for the server, if the client has it available.
2. Use Client ID Metadata Documents, if the authorization server indicates that it supports them.
3. Fall back to Dynamic Client Registration, which is deprecated as of this version, if the authorization server supports it.
4. Prompt the user to enter the client information, if no other option is available.